Picture a helpdesk product on the Claude API that offers Claude a ticket lookup, a shell and web search. For the ticket lookup, the team describes the inputs in its own schema and executes the lookup itself, which makes it a user-defined tool. For the shell, the team adopts Anthropic's published `bash` schema but runs the commands in its own code, so this is an Anthropic-schema tool. For search, the team enables `web_search` in the request and Anthropic runs the code, which is what a server-executed tool means.